`speed` is an optional body parameter of the Claude Messages API that sets the inference speed mode for one request. It accepts `"standard"` or `"fast"`. The `"fast"` value enables high output-tokens-per-second inference, known as fast mode. One condition depends on the model: some models require the `fast-mode-2026-02-01` beta header when `speed` is `"fast"`.

```json
{"speed": "fast"}
```